A call that suggests a plugin, skill or connector on claude.ai may run without a prior verdict from a Claude Enterprise organization's AI security server. The same may happen for built-in tools that list or search for those items, look for other tools, propose research or web search, move to a larger model, close the chat, report the user's local time, or read the user's saved memory and earlier chats. The server sees such calls and results later, in the conversation's next `prompt` event, if any. Inference hooks `tool_call` events might omit them even with **Validate tool calls** enabled.